**Who keeps track of accumulated scopes in MCP**

A Model Context Protocol (MCP) client that receives an insufficient-scope challenge may see only the scopes for the operation it just attempted. That is allowed: the 2026-07-28 authorization specification for HTTP-based transports recommends that servers put the current operation's needs in `scope` and does not oblige them to include earlier grants. Preserving existing permissions is therefore client-side work, done by taking the union of the previously requested set and the challenged scopes. This scope-union requirement belongs to the Step-Up Authorization Flow.